# Reply to a product manager asking about a "Sign in with Claude" button

Hi Priya,

Here are answers to your four questions about the feature.

On launch readiness: Anthropic offers Sign in with Claude as a Beta Service. That is prerelease software covered by our agreement with Anthropic, such as the Commercial Terms of Service, plus the Service Specific Terms. Its endpoints, parameters, and behavior can shift during the beta, and it might not suit production use.

On what users see: the button sends them to Claude, where they sign in and approve our app. If we request the scopes `openid email`, the approval page lists **Confirm your identity** and **Share your email address**, and we get their identity and email address. A greeting by name needs `profile` added to that space-separated list. For these scopes, the page doesn't ask for an organization.

On engineering effort: three parties take part, namely the user's browser, our back end, and `auth.claude.com`. Our back end performs five steps for every click, including clicks from returning users. The first is a redirect with a code challenge (a hash of a random value that we keep), and the last creates or links the account.

On the extras in your plan: letting logged-in customers add Claude as a login requires starting from a form instead of a link. Getting a new ID token later requires asking for a refresh token in the first step. The mobile app waits for the sign-in's result, so the sign-in must be completed on the phone that runs the app. Otherwise another person could be signed in as our user.

Sam